Keiko's fintech team keeps its Claude Code policy add-on in a GitHub repository. She would rather not copy folders onto every laptop, but she needs Claude Code to treat the add-on as the company's.

The add-on is a mod, a plugin that runs code inside Claude Code. On Claude Code v2.1.324 or later, a mod from a remote marketplace, such as a GitHub repository, counts as the organization's when managed settings do all of these:

- Set the mod's plugin to `true` in `enabledPlugins`.
- Declare the marketplace in `extraKnownMarketplaces`.
- List the mod's id, such as `acme-guard@acme-tools`, in `prependPlugins` (runs before users' mods) or `appendPlugins` (runs after them).

With `prependPlugins`, Keiko also lists `sec-default@builtin` to keep the built-in guard, the policy mod that Claude Code loads ahead of users' mods. To control when the mod's code changes, she pins the marketplace and the mod's entry.